# Permission matrix for the customer's own identities on an EFS bucket

An Amazon S3 bucket built by the CloudFormation template for Enterprise Frontier Safeguards (EFS) holds retained data, transcripts under `transcripts/`, and review files under `review-cases/`, `review-responses/`, `review-summaries/` and `review-notices/`. Staff access is granted in each identity's own IAM policy, and the stack stays as deployed.

| Task | Permissions | Limit |
|---|---|---|
| Read current files | `s3:GetObject` | `transcripts/` and the review folders |
| List files | `s3:ListBucket` | The same folders, by an `s3:prefix` condition |
| Decrypt | `kms:Decrypt` | The bucket's key |
| Read earlier versions | Add `s3:GetObjectVersion`, `s3:ListBucketVersions` | The same limits |
| Write responses | Add `s3:PutObject`, with `kms:GenerateDataKey` and `kms:Decrypt` | `review-responses/*` and the bucket's key |

Four notes apply to the table.

1. The folder limits do the protective work. One key encrypts everything, retained data included, so an identity holding `kms:Decrypt` should receive no S3 grant on any other folder.
2. A response is uploaded with the bucket's default encryption. Under another KMS key, Anthropic cannot read it. The stack's roles have read access to responses and no ability to write, change or delete them.
3. Role names can override a correct grant. A role called `anthropic-efs-readers` would be refused, since the bucket policy blocks names starting with `anthropic-efs-`. The only exception covers roles in the same AWS account that have no path and start with `anthropic-efs-<RoleDigest value>-`, where RoleDigest is the stack's 20-character identifier. Keep that prefix out of your roles' names and paths.
4. Editing the bucket policy or key policy is not the way to add access. After deployment, those policies, the bucket configuration, the roles and the role policies are off limits, apart from setting `ReviewExpiryDays` through `--parameter-overrides`.